**PreToolUse**

PreToolUse is the Claude Code hook event that executes before any tool runs. The plugin-dev hook-development skill says to use it to approve, deny or modify tool calls. Its output contains a `hookSpecificOutput` object, where `permissionDecision` is "allow", "deny" or "ask" and `updatedInput` carries modified fields, along with a `systemMessage` that gives Claude an explanation:

```json
{
  "hookSpecificOutput": {
    "permissionDecision": "allow|deny|ask",
    "updatedInput": {"field": "modified_value"}
  },
  "systemMessage": "Explanation for Claude"
}
```